To state federation settings in Python code instead of leaving them to environment variables, hand the Anthropic SDK client the path of the identity token file and four IDs: rule, organization, service account and workspace. The later `messages.create` call to `claude-opus-5-6` looks like any other Claude API request. The path goes in `IdentityTokenFile`, and the object that bundles everything for Workload Identity Federation is `WorkloadIdentityCredentials`.

```python
from anthropic import Anthropic, WorkloadIdentityCredentials, IdentityTokenFile

credentials = WorkloadIdentityCredentials(
    identity_token_provider=IdentityTokenFile("/var/run/secrets/anthropic.com/token"),
    federation_rule_id="fdrl_...",
    organization_id="00000000-0000-0000-0000-000000000000",
    service_account_id="svac_...",
    workspace_id="wrkspc_...",
)
client = Anthropic(credentials=credentials)

message = client.messages.create(
    model="claude-opus-5-6",
    max_tokens=1024,
    messages=[{"role": "user", "content": "Hello, Claude"}],
)
```